A support analyst remembers only part of the key under which a wallet's configuration was stored in TRES Finance and wants to narrow the list without scrolling through every override.

The `platformSettings` query in the TRES MCP GraphQL API accepts four filter arguments, all optional and combinable, as described in the tres-settings-management skill of the TRES Finance plugin for Claude Code. `platform`, of type `Platform`, selects a specific chain or exchange. `internalAccountId`, an `Int`, selects a specific wallet. `settingsId`, a `String`, requires an exact match on the storage key. `settingsId_Icontains`, also a `String`, does a partial match.

Since she knows only a fragment, `settingsId_Icontains` fits her case: the value "ethereum" matches a key such as "ethereum_714128", which an exact `settingsId` filter on "ethereum" would not.